Sometimes an organization's allowed-model list in Claude Code, `availableModels`, permits a particular model that an administrator wants shut off. Since version 2.1.283, dated September 25, 2026, that model can be blocked directly, and the block holds even though `availableModels` would otherwise let it through. The managed setting that release added for blocking specific models is `deniedModels`.